With an OAuth access token already in hand for a protected Model Context Protocol (MCP) server, the next step is handing it to Claude's MCP connector (beta) on the Messages API. The token travels in the definition of the server it belongs to, next to `type`, `url` and `name`, under the key `authorization_token`:

```json
{
  "type": "url",
  "url": "https://example-server.modelcontextprotocol.io/sse",
  "name": "authenticated-server",
  "authorization_token": "YOUR_ACCESS_TOKEN_HERE"
}
```

This object is one element of `mcp_servers`. For a full account of how the OAuth flow works, read the Authorization part of the MCP specification at https://modelcontextprotocol.io/specification/2025-11-25/basic/authorization.